Fetching proof from a shell that event number 41 belongs to your organization's beta Access Transparency log takes three inputs: the position, a Compliance API key and a version header. The position goes in the query string as `leaf_index=41`, and the version header is `anthropic-version: 2026-10-21`.

```bash
curl --fail-with-body -sS -G "https://api.anthropic.com/v1/compliance/transparency_log/inclusion" --data-urlencode "leaf_index=41" -H "x-api-key: $ANTHROPIC_COMPLIANCE_ACCESS_KEY" -H "anthropic-version: 2026-10-21"
```

Here the key is read from the `ANTHROPIC_COMPLIANCE_ACCESS_KEY` environment variable and sent in the `x-api-key` header.